**Q: What design principles does plugin-dev push you toward when you build a Claude Code plugin?**

Three stand out in the Plugin Developer Toolkit (`plugin-dev`), as its claude.com marketplace listing describes it. The first is security-first development. The second is portable configuration, which the toolkit approaches through environment variables. The third is progressive disclosure, a set of patterns that balance two goals: using context efficiently, and providing comprehensive guidance when it is needed. In the listing's own words, the toolkit emphasizes "progressive disclosure patterns that balance context efficiency with comprehensive guidance when needed."